**One or two days for reports to catch up**

Within 1 or 2 days, reports usually fix usage that they first filed under a project's earlier tag value or left without a value. The misplacement happens because a project tag change can need some hours to reach reports. If a project moves from `alpha` to `beta` through the Claude Admin API's beta project tag endpoints, later usage appearing under `alpha` for a while is this report timing at work.